Some sessions of a circuit-board review agent stopped starting the morning after an upgrade, and others were missing features. The hardware team runs on Kubernetes and wrote its own Dockerfile for the container in which the agent works, adding a few electronics tools. Nobody had rebuilt that container since the first install.

These symptoms match an outdated sandbox image in self-hosted Claude Managed Agents: with one, sessions can lack features or fail to start. A Kubernetes deployment that supplies its own sandbox image needs two actions on every upgrade:

1. Compare your Dockerfile with `kubernetes/sandbox/Dockerfile` in the new release's archive.
2. Rebuild your own sandbox image and push it.

For the next release, the team schedules the comparison and the rebuild ahead of the switch, while the old release is still running.